**Q: If I run a quick, low-effort scan with the Claude Security plugin for Claude Code, does it skip checking its findings and just dump every suspicion into the report?**

No. A finding reaches the report only after surviving verification, whatever effort level the scan uses. The plugin hands every candidate finding to independent verifiers whose job is to disprove it. They work from the code itself rather than from the report of it, and they are told to call the candidate a false positive unless they can confirm a real path to exploitation. Candidates that survive are what you read. The rest are discarded and never shown, which is why the plugin's reports stay short.